**What a beta header is for**

A beta header is Claude Platform's way of opening experimental features and new model capabilities to a request before they become part of the standard API. `message-threads-2026-08-12` is one example. It is required for message threads, the beta feature that keeps a conversation on the server for a short time so that Messages API requests can carry only the newest messages. A developer who wants threads sends that header together with the `thread` parameter.